**Credentials for changing the IP allowlist in Claude Enterprise**

A Claude Enterprise organization that replaces its IP allowlist through the Claude API authenticates with an Admin API key created at the organization level. Being an Admin API key is not the only condition, since the key also needs a particular scope. For the beta Replace IP Allowlist endpoint, `POST /v1/organizations/ip_allowlist`, that scope is `write:ip_allowlist`.